**From Scan to Send: The Sequence of a Morning Note**

The morning-note skill in Anthropic's anthropics/financial-services repository walks Claude through four steps, in order, to produce an analyst's note for the morning meeting.

**Step 1: Overnight Developments.** Claude gathers material on the covered companies. Alongside earnings and guidance, it scans News & Events for merger and acquisition announcements or rumors, changes in management, product launches or regulatory decisions, upgrades or downgrades issued by competing analysts, and macro data or policy changes that affect the sector. Market Context comes next: overnight futures and pre-market moves, how sector exchange-traded funds (ETFs) performed, any relevant moves in commodities or currencies, and which key economic data releases fall on that day.

**Step 2: Morning Note Format.** The findings go into a template. Its Overnight/Pre-Market Developments section gives each company a single line that summarizes the earnings or news and adds "our take", and it also records any relevant sector or macro development. Its Key Events Today section turns to the coming day, listing by time the earnings calls, the economic data releases (with expectations compared to "our view"), and any conference or investor day.

**Step 3: Quick Takes on Earnings.** This step applies if a coverage company reported, and it adds a quick reaction to the results.

**Step 4: Output.** The note is prepared for distribution.

Economic data appears at two points in the sequence. Step 1 identifies the day's key releases, and Step 2 places them on the timed list with the analyst's view beside expectations.